# Code review: a script that renames a Claude Enterprise RBAC Group

The submitted shell script was meant to rename an RBAC (role-based access control) Group through the Claude API's beta Update RBAC Group endpoint:

```bash
curl https://api.anthropic.com/v1/organizations/rbac_groups/Engineering \
    -d '{"name": "Platform Engineering"}'
```

**Blocking: the path holds a name.** The last segment of the URL is the path parameter `rbac_group_id`, a string that must be the group's ID, for example `rbac_group_012rppKaSVsmTo6NqRDXQXNF`. A name would also be a poor identifier, since RBAC Group names are not uniqueness-enforced and two groups can both be called "Engineering".

**Blocking: no credentials.** Add `Authorization: Bearer $ANTHROPIC_API_KEY`. Wrap this header in double quotes so that the shell expands the variable.

**Blocking: the body type is not declared.** The body is JSON, so send `Content-Type: application/json` with it.

**Suggestion: state the API version.** The `anthropic-version` header is an optional string, so its absence is not a defect. Anthropic's example request sends `anthropic-version: 2026-10-21`, and the revision below does the same.

**Revised script:**

```bash
curl https://api.anthropic.com/v1/organizations/rbac_groups/$RBAC_GROUP_ID \
    -H 'Content-Type: application/json' \
    -H 'anthropic-version: 2026-10-21' \
    -H "Authorization: Bearer $ANTHROPIC_API_KEY" \
    -d '{"name": "Platform Engineering"}'
```

**Request: add a usage comment.** Whoever runs the script should know its two limits. The RBAC Groups API is open to Claude Enterprise organizations only, and a group whose source type is `"scim"` (provisioned by an identity provider) cannot be modified via the API, so the script cannot rename it.